Reading logs for her translation-agency connector, Elena sees one manuscript trigger the same tool twice with identical arguments. She starts sketching an in-memory map of recent calls to work out which is which.

She doesn't need the map. A file upload from Claude, under the experimental MCP extension `io.modelcontextprotocol/files`, takes two calls. The server answers the first with a target for the file. The second repeats the arguments and adds `requestState`, the string that her server issued. In `@modelcontextprotocol/server` 2.4.0, a TypeScript `tools/call` handler reads it with `ctx.mcpReq.requestState()`:

```ts
const state = ctx.mcpReq.requestState();
return state === undefined
  ? await firstCall(request.params, ctx)
  : await secondCall(request.params, declared, ctx, state);
```

A value of `undefined` marks a first call, and anything else marks the second. `firstCall` returns the upload request, and `secondCall` is Elena's own function. A first call can arrive more than once, and the second call doesn't prove that the bytes arrived.